A contractor named Tomás joins a game studio and is told only that "we get Claude through Google." He finds two sets of Claude Code instructions mentioning Google Cloud and cannot tell which applies.

Two distinct offerings exist. Claude Models on Google Cloud (Anthropic managed) is the Claude API that Anthropic runs, accessed through a customer's Google Cloud project. Separately, Google Cloud offers Claude through Google Cloud's Agent Platform, which was formerly called Vertex AI and is managed by Google.

Tomás first needs to learn which one the studio uses. If it is Agent Platform, he follows the "Claude Code on Google Cloud's Agent Platform" setup and skips the Anthropic-managed steps. If it is the Anthropic-managed offering, he uses the setup built around `CLAUDE_CODE_USE_ANTHROPIC_GOOGLE_CLOUD`, which needs Claude Code v2.1.307 or later.